A team shipping a real-estate research agent wrote a quick blocklist for the folder where the agent saves findings: any file location containing `../` is refused. A tester wonders whether the same trick could be spelled differently.

It can. The agent uses the memory tool on Claude Platform, in which Claude requests operations on files under `/memories` and the team's handler performs them. Traversal sequences, the path fragments that step up out of a directory, come in several forms. The handler should reject `../`, `..\\` and other traversal patterns, and watch for URL-encoded versions such as `%2e%2e%2f`. A Python check might start like this:

```python
def has_traversal(path):
    lowered = path.lower()
    return any(s in lowered for s in ("../", "..\\", "%2e%2e%2f"))
```

This list is not exhaustive. It works alongside resolving each path to its canonical form and confirming that the result remains within the memory directory.